`bond_future_price` is the LSEG tool that the `/analyze-bond-basis` command of the LSEG Financial Analytics Plugin uses to price a bond future. The command tells Claude to call it with the future's RIC, the instrument code supplied by the user. Claude is to extract five things from the result: the fair price, the identifier of the cheapest-to-deliver (CTD) bond, the delivery basket with its conversion factors, the contract DV01 (the value change per basis point) and the delivery dates.